A returning user who signs in again through an app that requests `offline_access` may already have a refresh token on file. Replace the stored one with the new value. The write happens in Step 5 of Sign in with Claude, the account creation or linking step, and the token is stored alongside the user's `sub`. The new value comes from the Step 3 code exchange, whose response carries it as `refresh_token`. Signing in with Claude is prerelease beta software.